**Q: Can I put labels or an empty option list inside `items` of an untitled multi-select enum in MCP?**

Neither is allowed by the meta-schema proposed in SEP-1330, the Model Context Protocol (MCP) elicitation enum proposal created on 2025-08-11. In `UntitledMultiSelectEnumSchema`, the definition for choosing several values that have no display names, the `items` object requires exactly two properties. One is `type`, which must be the constant `"string"`. The other is `enum`, an array of strings with at least one item, which rules out an empty list. Additional properties are not permitted in `items`, so labels have no place there.

```json
"items": {
  "type": "string",
  "enum": ["Red", "Green", "Blue"]
}
```

Display names belong to the proposal's titled varieties. SEP-1330 records the design as accepted, so check the current MCP specification for later changes.